`TextEdit`, `ButtonEdit`, `MemoEdit`, `ComboBoxEdit`, `ImageComboBoxEdit`, `CheckedComboBoxEdit` and `LookUpEdit` are editors in the `BaseEdit` hierarchy of DevExpress WinForms, and they sit under `DevExpress.XtraEditors`. DevExpress describes one skill in its Dx Winforms plugin for Claude as covering all editors found there, these seven included. The name of that skill is `devexpress-winforms-editors`.